Luis manages internal communications at a retailer and has to write the announcement for staff who already use `@Claude` in Slack. The app name and handle look unchanged after the update, so he wonders what people will actually notice.

His announcement should lead with ownership. After the switch from the earlier Claude in Slack to Claude Tag, the visible difference in channels is that work belongs to the channel and no longer to the person who asked. The earlier app linked each user's claude.ai account, answered as that person and used their connectors. Claude Tag has a single identity for the team and keeps one persistent session per thread, shared with the channel.

Luis should add the exception: this shift applies to channels. One-to-one direct messages still run on the user's own claude.ai account, as they did before.